**`webhooksSecretToken` and the ngrok forward in Zoom Rivet**

`webhooksSecretToken` is a Zoom Rivet setting whose value must match the app's configuration. The Rivet troubleshooting guide in the partner-built Zoom plugin, part of Anthropic's knowledge-work-plugins repository, lists that match among the things to verify when webhooks never reach handlers, a failure in which `client.start()` succeeds but no event callbacks fire. The same list includes the ngrok forward, which should be active and mapped to the port of the Rivet receiver.